**`case.yaml` in a Claude Code plugin eval case**

`case.yaml` describes a `claude plugin eval` case in YAML, as an alternative or a companion to `prompt.md`, and adds fields that point at other files. It requires `schema_version: "1.1"` and `name`. At the top level go `description`, `tags`, `plugins`, `runs`, and `expected_outcome`. Under `execution:` go `model`, `max_turns`, `timeout_seconds`, `allowed_tools`, `disallowed_tools`, `append_system_prompt`, and `env`. Claude Code v2.1.269 or later is required.

```yaml
schema_version: "1.1"
name: summarize-diff
tags: [smoke]
runs: 3
execution:
  max_turns: 20
  allowed_tools: [Read, Glob, Grep, Skill]
```